**Putting back what the recheck couldn't find**

A veterinary-records company uses Claude to draft visit summaries, and its Azure subscription has been connected to Anthropic since winter. Today an admin refreshed that linked account in the Verification Portal, where AWS accounts, Google Cloud projects and Azure subscriptions are linked, and read "Couldn't verify access". She wants the shortest path to a clean result.

The fix is to grant the access again, in two steps:

1. Open the **Linked accounts** page, click **Link account**, and enter the same account. A Google Cloud project is entered by its project ID, not by the number that the page lists.
2. Run the setup that the portal shows, click **I've granted access**, and then click **Verify**.

The subscription stays linked while she does this. Should "Account limit reached" appear when she clicks **Next**, she contacts Anthropic support and says that the account is already linked.